An operations analyst wants to load each migration step's time and token use into a spreadsheet without cleaning it up first. The gap inventory prompt in Anthropic's Claude Code Migration Kit has Claude append one timestamped line for the step to `migration/cost-log.tsv`. If the file is absent, Claude creates it with this header, where `\t` is a tab:

```
step\ttimestamp\twall_clock_min\ttokens\tsubagents\tmodel
```

Rows are plain tab-separated values with no `key=` prefixes. Real values are used where available and `unknown` where not. The prompt's example of a valid row is:

```
3	2026-06-11T14:02Z	21	2035336	35	claude-sonnet-4-6
```

The step number and values vary from run to run, but the format doesn't, so the analyst can rely on the same six columns.